A research software developer supports five labs that all annotate new single-cell datasets from an atlas. He would like one reusable function in place of a notebook full of copied steps.

The complete pipeline in the scvi-tools label transfer guide, part of Anthropic's bio-research plugin, is a function called `transfer_labels`. It transfers cell type labels from annotated reference data to unannotated query data with scANVI. Its signature is `transfer_labels(adata_ref, adata_query, cell_type_key="cell_type", batch_key=None, n_top_genes=3000, confidence_threshold=0.5)`.

`cell_type_key` names the annotation column in the reference, `batch_key` is an optional batch column, `n_top_genes` is the number of highly variable genes, and `confidence_threshold` is the minimum confidence for predictions. The function returns three objects: the annotated query AnnData, the reference scANVI model and the query scANVI model.

```python
adata_annotated, ref_model, query_model = transfer_labels(
    adata_ref,
    adata_query,
    cell_type_key="cell_type"
)
```